To see which directory connectors an organization's members have been asking for, with the most recently requested at the top, a caller sends a `GET` to the collection path with no connector ID in it:

```
GET /v1/organizations/connector_requests
```

The response lists the Connector Requests that belong to the organization. In the Claude platform's beta API, this operation is named List Connector Requests.